**Q: All I added was one line in `.gitignore` next to my feature code, and now `/ship` won't commit. It says "Your work changes files that can run code or set rules elsewhere". What's that about?**

Claude Code's `/ship` checks the name of each changed file before it commits. It prints that message and leaves the commit to you when a changed file configures git, CI, or a coding agent. `.gitignore` falls in that group because it configures git. The way forward is to commit your work yourself, on a branch other than the default branch. Once the commit is made, run `/ship` again with the same arguments that you used originally.